A settings hook in Claude Code is a shell command, HTTP request, or prompt that runs on a lifecycle event. You write it as a script plus a `settings.json` entry. It can decide whether a tool call or prompt goes ahead, change a tool call's arguments and result, and add context for Claude. Choose it over a mod (JavaScript or TypeScript functions running in Claude Code's process) when a script you already have can block, allow, or log the event.